**Matching an organization to a Claude Code settings delivery method**

Consider a company with a Claude for Teams or Enterprise organization on claude.ai where some laptops fall outside MDM. For Claude Code managed settings, that company should pick server-managed settings. A different company, one whose devices are all under MDM or one without a Teams or Enterprise organization on claude.ai, should deliver its Claude Code policy through an MDM policy or through the managed settings file, `managed-settings.json`.